Devon is filling in a chart for a Kubernetes deployment that serves Claude Managed Agents (CMA) sessions. He searches for a command-line option to pass the environment key and finds none.

`cma-dispatcher`, which polls a CMA work queue and provisions sandbox pods, takes three required settings only as environment variables:

- `ANTHROPIC_ENVIRONMENT_KEY` is the environment key.
- `ANTHROPIC_ENVIRONMENT_ID` is the environment the dispatcher serves.
- `ANTHROPIC_BASE_URL` is `https://api.anthropic.com` or a custom API base URL.

Configuration comes from the environment, supplied as one Kubernetes Secret, plus flags. Every configuration flag takes its default from the `CMA_DISPATCHER_*` variable of the same name, so the chart can set either form. For example, `-sweep-interval` pairs with `CMA_DISPATCHER_SWEEP_INTERVAL`, and `-log-format` pairs with `CMA_DISPATCHER_LOG_FORMAT`.